**Starting Claude Code in a fresh, isolated checkout**

To get a separate working directory, a new branch and a Claude Code session in one command, launch Claude Code with a worktree name. Unless you change how worktrees are created, the name decides both locations: files go under `.claude/worktrees/<name>/` at the root of the repository, and the branch is `worktree-<name>`. The option that does this is `-w`, written in full as `--worktree`.

```bash
claude -w feature-auth
```